# How to lay out a model-by-effort test grid for the Claude API

Effort is a per-request level on the Claude Platform, with values such as `low`, `medium`, and `high`, that trades cost for intelligence. A test that only swaps model names at default effort misses some of the cheapest configurations. Build a grid instead, and score each cell on cost per solved task.

1. **Run both models at their defaults.** Record accuracy and cost together, because both can rise. On Anthropic's 478-problem SWE-bench Pro subset, priced as a customer is billed, Claude Opus 5 gained 12 points of solved tasks over Claude Opus 4.8 and cost 21% more per solved task. The Opus 4.8 side of that comparison is a single run.

2. **Add the newer model at `low`.** In the same measurements, one run of Claude Opus 5 at `low` outscored Claude Opus 4.8 at its default while spending about 30% as much per solved task.

3. **Add the neighboring tier.** Note that defaults differ by model. Claude Opus 5.5 defaults to `medium` and Claude Sonnet 5.5 to `high`. At those settings Opus 5.5 solved about 5 percentage points more of the subset, cost about twice as much, and did slightly more work per task.

4. **Keep a low-effort single-model cell when testing delegation.** An orchestrator is a model that hands work to a worker model. On DeepWideSearch, 220 questions in 15 domains that mix many-row collection with multi-hop retrieval, Claude Fable 5 at `low` equaled an orchestrator using a Claude Sonnet 5 worker and cost 29% less. It needed 4.5 minutes per problem, against 7.9 at the default effort.

The SWE-bench Pro subset scores are not comparable to the public leaderboard, so fill the grid with your own tasks.